`apiKey` is the constructor option of the Anthropic TypeScript SDK client for injecting one specific key, and it is reserved for that need. Local development should use the argument-free form, which avoids a hardcoded key by resolving credentials from `ANTHROPIC_API_KEY`, `ANTHROPIC_AUTH_TOKEN` or an `ant auth login` profile.

```typescript
import Anthropic from "@anthropic-ai/sdk";

// preferred for local development
const client = new Anthropic();

// only when a specific key must be injected
const keyedClient = new Anthropic({ apiKey: "your-api-key" });
```